`policy_mode: layered` makes the Claude apps gateway refuse to start on certain settings. One is a `!` negation pattern in a `Read` or `Edit` rule inside `permissions.deny` or `permissions.ask`, in any policy, the `match: {}` catch-all included. Another is a limit on hooks placed outside the catch-all: `disableAllHooks`, `allowedHttpHookUrls` or `httpHookAllowedEnvVars` in any policy other than `match: {}`. These two cases are not the complete list of refused settings.